`anthropic.BetaSessionEventSendParams` is the Go SDK struct that carries events into a Claude Managed Agents session (beta). Its `Events` field is a slice of `anthropic.BetaManagedAgentsEventParamsUnion`, a union type in which each element sets a variant such as `OfUserMessage`. The struct goes to `client.Beta.Sessions.Events.Send`, following the context and the session ID. The session's stream should be open before a message is sent, since it delivers only events that occur after it opens.

```go
_, err = client.Beta.Sessions.Events.Send(ctx, session.ID, anthropic.BetaSessionEventSendParams{
    Events: []anthropic.BetaManagedAgentsEventParamsUnion{{
        OfUserMessage: &anthropic.BetaManagedAgentsUserMessageEventParams{
            Content: []anthropic.BetaManagedAgentsUserMessageEventParamsContentUnion{{
                OfText: &anthropic.BetaManagedAgentsTextBlockParam{Text: "Review the auth module"},
            }},
        },
    }},
})
```